An administrator who worries about losing data by disabling design systems (brand and style templates that Claude follows for designs and slides) in Claude Desktop on third-party (3P) loses none, because turning them off deletes nothing. A conversation in which a deck was being built with a company design system stays on that design system afterward. The setting that turns the feature off in this way is `artifactsDesignSystemsEnabled`, set to `false` in Claude Desktop 19.9903.0 or later.